`credentials->create`, reached through `$client->beta->vaults` in the Anthropic PHP SDK, places a credential inside a Claude Managed Agents (beta) vault, which stores MCP server credentials. It takes the named arguments `vaultID`, `displayName` and `auth`. Two naming styles meet in the call: the arguments are camelCase, while the keys within the `auth` array (`mcp_server_url`, `access_token`, `expires_at`) are snake_case.

```php
$credential = $client->beta->vaults->credentials->create(
    vaultID: $vault->id,
    displayName: "Alice's Slack",
    auth: [
        'type' => 'mcp_oauth',
        'mcp_server_url' => 'https://mcp.slack.com/mcp',
        'access_token' => 'xoxp-...',
        'expires_at' => '2026-04-15T00:00:00Z',
        'refresh' => [
            'token_endpoint' => 'https://slack.com/api/oauth.v2.access',
            'client_id' => '1234567890.0987654321',
            'scope' => 'channels:read chat:write',
            'refresh_token' => 'xoxe-1-...',
            'token_endpoint_auth' => [
                'type' => 'client_secret_post',
                'client_secret' => 'abc123...',
            ],
        ],
    ],
);
```